**Q: I see a regex tool search and a BM25 tool search in the Claude API. Is BM25 the replacement for regex? And do I have to hardcode the date?**

Neither one replaces the other. `tool_search_tool_regex_20251119` and `tool_search_tool_bm25_20251119` are two search algorithms that were released together, so treat them as variants and not as successive versions. Both are server tools that run on Anthropic's infrastructure, and neither requires a beta header.

The date is optional. Tool search also accepts undated aliases as the `type` value:

- `tool_search_tool_regex`
- `tool_search_tool_bm25`

Each alias resolves to the latest dated version. Use the dated string to name a specific version, or the alias to follow the newest one.